**Supplying plugin settings in a setup script**

Nadia writes the onboarding script that prepares laptops for new engineers. It installs a Claude Code plugin from the shell, and the plugin needs a service address. She expected the install to pause and ask for it. It never does, so she has been emailing each new hire instructions to fill the value in later.

Run in a shell, `claude plugin install` doesn't prompt for a plugin's `userConfig` values, the options the plugin declares for users to set. It does save any `--config KEY=VALUE` values passed to it, one flag per option. Nadia puts the address directly in her script:

```shell
claude plugin install my-plugin@my-marketplace --config api_url=https://example.com
```

The key must be one the plugin's manifest declares. With an undeclared key, the plugin still installs, but the command warns that `--config` was not applied.